**Q: If my Claude Code `ConfigChange` hook rejects an edit to `.claude/settings.json`, does that roll the edit back?**

It doesn't. What the hook blocks is the settings or skill reload that follows the change. To block it, exit with code 2 or return this top-level JSON:

```json
{
  "decision": "block",
  "reason": "Configuration changes to project settings require admin approval"
}
```

Leaving `decision` out allows the reload. To get rid of a settings change, you have to undo it on disk and then restart each running session. Blocking also has no effect on `policy_settings` changes (`managed-settings.json` or files in `managed-settings.d/`), where Claude Code ignores the decision.